**Parent organization reports on Get Token Usage By Dimension**

Get Token Usage By Dimension (`GET /v1/organizations/analytics/usage`), a beta endpoint in the Claude API, can report a parent organization's token usage across its child organizations. Child organizations that have HIPAA readiness enabled are left out of that report. If the parent has child organizations and every one of them has HIPAA readiness enabled, the endpoint answers the request with a 400 error.